# Troubleshooting: access, approvals and data in Claude Code

**Symptom: Claude Code read files and never asked permission.**
This is expected. Claude Code, Anthropic's coding agent, reads what it is given access to, and reads inside the working directory don't trigger a permission prompt.

**Symptom: Claude Code stops and asks for approval.**
Permission prompts gate three kinds of action: edits, shell commands, and anything outside the working directory. A request to change a file or run a test suite falls under the first two. A read of a file that lives outside the working directory falls under the third.

**Concern: "If it can read my repository, where does the code go?"**
Claude Code runs on your own machine. It sends context to Anthropic's API for inference, meaning the model's processing of the request, and no third-party servers take part. On the Enterprise plan, your code and prompts aren't used to train models.

**Concern: a refactor might begin before you have seen the approach.**
Ask for plan mode in the request itself. The Claude Code communications kit suggests this wording for a safe refactor: "refactor [module] to [goal] — use plan mode so I can review first."

**Concern: changes are finished, but you are unsure about committing them.**
Have Claude Code review your working diff, the changes not yet committed, with a prompt such as "look at my working diff and tell me what looks risky." Review the diff yourself too before committing, since Claude can be confidently wrong.